# Where settings for the Claude Code VS Code extension live

People who use Claude Code inside VS Code meet three kinds of settings, and each kind is changed in its own way.

The first kind belongs to the extension itself. To reach these, press `Cmd+,` on a Mac or `Ctrl+,` on Windows and Linux, then search for "Claude Code".

The second kind is shared between the extension and the Claude Code CLI. Permission rules, hooks and environment variables are Claude Code settings, so both tools use them. An individual sets them in `~/.claude/settings.json`. They can also be shared with a team, or set for a whole organization through managed settings.

The third kind is VS Code's own settings, which the extension follows. Fonts are one case: searching VS Code's settings for `chat font` finds the options that style the Claude Code chat panel, and the same options style VS Code's built-in chat too.

Selection handling draws on both VS Code settings and an extension setting. By default, the extension adds the text you select to your message in the chat panel. For two groups of files it adds at most the file's path and leaves the selected text out:

- Files inside the workspace that match `files.exclude` or `search.exclude`.
- Files that git ignores, provided VS Code's `search.useIgnoreFiles` and the extension's `respectGitIgnore` are both on. Both are on by default.

The filter applies to the chat panel alone. When the Claude Code CLI runs in VS Code's integrated terminal, Claude can receive text selected in those same files.